A data analyst fixed an axis label on a survival curve in her Claude Science chat, yet her manager says the link she sent last week still shows the mistake. She is also about to send a link to the notebook behind the plot.

A shared link to a Claude Science result shows a copy of the version that was shared, so later revisions don't appear automatically. To update the copy, she opens the newer version and selects **Share** again; the button may read **Shared**.

The notebook needs a check before it goes out. A shared notebook file includes its code, so she should read through it for keys and passwords first.